Take the issuer URL of a self-hosted Claude Managed Agents deployment, write `wimse` where it says `https`, and add `/issuers/default/agent/` and then the agent's ID. One variation exists: if the operator gave a tenant ID for this agent, the path becomes the following.

```
/issuers/<tenant ID>/agent/<agent ID>
```

The finished string is the `sub` of the agent's workload authorization grant. A Keycloak administrator types it into **User ID** when linking the agent's user to the deployment's identity provider.